Managed Agents: Road Trip Planner, in Anthropic's claude-quickstarts repository, is a national-park road trip planner built directly on a Claude Managed Agents session. It is written in Next.js with no chat framework and no database. Four API features appear on one screen:

- token-by-token streaming with `event_deltas` on the session event stream
- vault credentials injected at a specific request location (`injection_location`)
- a per-session model override with `agent_with_overrides`
- a `multiagent` coordinator that hands its draft to a reviewer agent in a session thread